A document's path appears in neither report that Claude for M365 makes about an unfinished tool call. Both reports say which Office app ran the call, give the tool's name or fixed label, note whether the extra script protection was enabled and whether the build finding the leftover record also began the call, and place the elapsed time in a range. The leaner report, the metric, adds nothing further. The one that also includes that app's version, the IDs of the pane and the conversation, and the exact elapsed time is the usage event.